**Okta wants an exact redirect URI for Claude Desktop's bootstrap sign-in. What do I register?**

*With Entra ID we never set a port, but now we're on Okta and it demands one.*

Use `redirectPort`, an integer in the `bootstrapOidc` object that fixes the loopback port for the sign-in redirect. Left unset, Claude Desktop picks a free port each time. That suits Entra ID, which accepts any loopback port, so leave it unset there. A provider that requires an exact port match, such as Okta, needs it set. With an example port of 8400:

```json
{"clientId":"YOUR_CLIENT_ID","issuer":"https://idp.example.com","scopes":"YOUR_SCOPES","redirectPort":8400}
```

Register `http://127.0.0.1:<port>/callback` at the provider, here `http://127.0.0.1:8400/callback`. If `redirectHost` is `localhost`, register `http://localhost:<port>/callback` instead.